`betaZodTool` comes from `@anthropic-ai/sdk/helpers/beta/zod` in the Anthropic TypeScript SDK and needs Zod 3.25.0 or higher. It builds a tool for the beta tool runner, which executes tools that Claude calls. Its argument is an object with `name`, `description`, a Zod `inputSchema`, and an async `run` function that returns the result.

```typescript
import { betaZodTool } from "@anthropic-ai/sdk/helpers/beta/zod";
import { z } from "zod";

const getWeatherTool = betaZodTool({
  name: "get_weather",
  description: "Get the current weather in a given location",
  inputSchema: z.object({
    location: z.string().describe("The city and state, e.g. San Francisco, CA")
  }),
  run: async (input) => {
    return JSON.stringify({ temperature: "20°C", condition: "Sunny" });
  }
});
```